A help desk software vendor already has thousands of business customers and wants Anthropic to distinguish their traffic. An engineer writes a script that registers them all in a loop, and partway through the calls start failing with `429`.

The script is creating user profiles, one Claude API record per end customer, with `POST /v1/user_profiles`. It hasn't hit a ceiling on the total, because an organization can hold any number of profiles. The rate of creation is what's limited. Going over that limit returns a `429` error with a `retry-after` header, which the script should respect before trying again.

For a large backfill like this, the better first step is to contact the Anthropic account team before starting. They can raise the creation limit for the bulk registration of an existing customer base.